During a rough morning, a news-digest app sees Claude requests fail while its cloud key service times out. The developer checks the webhook log for a key alert and finds it empty.

Silence is possible here. Organization webhooks (beta, Claude API) start `external_key.failed` and `external_key.recovered` from a real refusal of a customer-managed encryption key. When the key management service (KMS) has an outage or times out, that isn't a refusal, so both events might be missed.

A second case is wider. If keys at several organizations begin failing at about the same time, the cause might be Anthropic or a cloud provider. An organization might then miss both events, along with the emails that usually go to members who can manage encryption keys. The app covers these gaps by alerting on the Messages API errors `cmek_key_disabled`, `cmek_key_network_blocked` and `cmek_key_unreachable`.